`/config chrome=true` behaves differently from Claude Code 2.1.285 onward. It used to enable Claude in Chrome by default; now it directs the user to the /config panel. The opposite form keeps its effect and still turns Claude in Chrome off when it was on:

```
/config chrome=false
```